**Briefing: the GrowthX plugin for Claude**

GrowthX is a plugin listed in the Claude plugin marketplace, at claude.com/marketplace/plugins/growthx. The listing introduces it as "GrowthX for Claude" and says that the plugin does its work through the GrowthX connector.

The full description in the listing is a single sentence: "GrowthX for Claude: write and edit briefs and articles, check drafts against the workspace's Learned Rules, keep the Context current, plan the strategy, analyze the site and read reports, through the GrowthX connector."

Those activities can be read as two groups. The first concerns written content. According to the listing, the plugin is used to write briefs and articles and also to edit them. It is used as well to check drafts, and the standard for that check is the workspace's Learned Rules.

The second group covers work beyond an individual draft. The listing names four such tasks: keeping the Context current, planning the strategy, analyzing the site and reading reports.

Two terms in the description, Learned Rules and Context, are capitalized as names. The Learned Rules are described as belonging to the workspace and as the thing that drafts are checked against. The Context is described as something that the plugin is used to keep current. The closing phrase, "through the GrowthX connector," follows the whole list of tasks, so it covers the content tasks and the planning, analysis and reporting tasks alike.